**Back after months away from our Claude integration. How do I catch up on what I missed?**

Read the Claude Platform Release Notes:

```
https://platform.claude.com/docs/en/release-notes/overview.md
```

The entries are dated, so you can work forward from the day you last touched the code. They record additions and changes to four kinds of things: models, features, parameters and defaults. Go through the recent entries and note any that involve something your integration uses, including defaults for settings that your code never sets explicitly. An agent can do this reading for you through the Claude Platform docs MCP server or, as a fallback, by fetching that `.md` URL, which returns Markdown.